A graduate student has built an agent that works through long batches of lab notes, and its conversation history keeps growing as the work goes on. A labmate suggests compacting the context, but she has no idea which pieces to use or how they fit into her agent.

In any tool that has the claude-api skill, Anthropic's bundle of Claude API knowledge, she can type this request to Claude:

"Add context compaction to my agent."

The skill then walks her through the compaction primitives, meaning the basic building blocks for compaction, and the agent patterns described in Anthropic's docs. The request works where the skill is available, which includes Claude Code, Warp, and JetBrains IDEs.